Scholar Gateway, the Wiley connector for Claude, is often used to get information on the latest research in a particular field of medicine or pharmaceuticals. It suits this purpose because it searches current literature from Wiley journals and research databases and returns answers with verifiable citations. The connector is in Beta, requires a Wiley subscription, and does not yet include content from publishers other than Wiley.